**Handing off a whole report instead of chatting through it**

Priya manages a regional sales team and builds her monthly summary by pasting numbers into a chatbot, reading the reply, and asking for fix after fix. She wants to hand the job over and get a finished document back.

Claude Cowork fits this need. Working with it is less like prompting a chatbot and more like briefing a smart colleague who disappears into a task and returns with something done. The handoff runs as a loop with four steps:

1. Write the prompt.
2. Answer the clarifying questions Claude asks before it begins.
3. Steer mid-task if the work drifts.
4. Review the finished deliverable, meaning the file Claude produced.

Priya stays involved at each step, but her role is to brief, redirect and check the summary while Claude does the work in between.